**Doesn't `tool_choice` of `any` already make sure the inputs conform to my JSON Schema?**

The `any` type covers the call itself: Claude must use one of your tools and picks which. To guarantee schema-matching inputs as well, the Claude API has you pair it with strict tool use by adding `strict: true` to your tool definitions. In Python:

```python
tools = [{
    "name": "get_weather",
    "description": "Get the current weather in a given location",
    "strict": True,
    "input_schema": {...},
}]
tool_choice = {"type": "any"}
```

The pairing needs a model that accepts forced tool use, such as Claude Opus 5. Claude Fable 5.2 and 5.1, Claude Mythos 5.2 and 5.1, Claude Opus 5.6 and 5.5, and Claude Sonnet 5.6 and 5.5 answer `any` with a 400 error. Manual extended thinking (`thinking: {type: "enabled"}`) also returns an error with `any`.